Skiers ask a resort's lift-status bot questions all day, and each Claude API call repeats the same long prefix. The developer wonders how often prompt caching would pay off. The app never stored token usage, but its web server did record the time of every request.

Those timestamps are enough to simulate a TTL walk. The TTL is how long a cached entry lives, and a cache read refreshes the entry. So a request counts as a hit whenever the gap to the previous request is less than or equal to the TTL:

```python
def hit_rate(timestamps, ttl_seconds):
    ts = sorted(timestamps)  # seconds
    hits = sum(1 for a, b in zip(ts, ts[1:]) if b - a <= ttl_seconds)
    return hits / len(ts)
```

The result is an estimate, not a measurement, but it follows the bot's real traffic pattern. Logged `response.usage` data, once available, measures the hit rate outright.